Mei is writing an announcement bot for a warehouse team, and it runs in Docker with no real microphone. She has covered setup and sending, and she wonders what her software microphone should do when it stops or is torn down.

The headless virtual mic example in the Zoom plugin's Video SDK for Linux guide (anthropics/knowledge-work-plugins) implements four `IZoomVideoSDKVirtualAudioMic` callbacks:

```cpp
class MyMic : public IZoomVideoSDKVirtualAudioMic {
    IZoomVideoSDKAudioSender* sender_;

    void onMicInitialize(IZoomVideoSDKAudioSender* sender) override {
        sender_ = sender;
    }

    void onMicStartSend() override {
        // Send PCM audio
    }

    void onMicStopSend() override {}
    void onMicUninitialized() override { sender_ = nullptr; }
};
```

`onMicInitialize` stores the audio sender, the object used for sending. `onMicStartSend` is where PCM audio goes out. `onMicStopSend` handles stopping and is left empty in this example. `onMicUninitialized` resets the sender pointer to `nullptr`. Mei adds the last two methods to her class.